# Migration Notes: From Hand-Written HTTP Calls to the Anthropic TypeScript SDK, Keeping Traces Linked

A TypeScript service that talks to the Claude API over raw HTTP, or through some other client, has to attach OpenTelemetry trace context itself. Trace context is the information that identifies the active span, the timed operation currently in progress, so that the span on the API side can be tied to it.

## Before: manual injection

With `@opentelemetry/core` and `@opentelemetry/api`, one call copies the active span's context into the `headers` object of the outgoing request:

```typescript
new W3CTraceContextPropagator().inject(context.active(), headers, defaultTextMapSetter);
```

## After: the SDK sends the headers

Switching to `@anthropic-ai/sdk` moves header writing into the SDK, which sends `traceparent` and `baggage` using whichever propagator is registered globally. This is the step that is easy to miss during the move: the `TracerProvider` class in `@opentelemetry/sdk-trace` does not register a propagator, so the application must. Add this at startup:

```typescript
import { propagation } from "@opentelemetry/api";
import {
  CompositePropagator,
  W3CBaggagePropagator,
  W3CTraceContextPropagator,
} from "@opentelemetry/core";

propagation.setGlobalPropagator(
  new CompositePropagator({
    propagators: [new W3CTraceContextPropagator(), new W3CBaggagePropagator()],
  }),
);
```

`W3CTraceContextPropagator` is the same class the manual version used. It is now handed to the global registry, together with the baggage propagator, instead of being invoked per request.

## What the trace looks like afterwards

Make each SDK call while one of your own spans is active. The result has three levels: your span on the outside, the SDK span within it, and the API span within the SDK span. The nesting of SDK spans under yours depends on a registered context manager.

Any code path that still bypasses the SDK keeps the manual `inject` call.